Spend is a new section of the Organization settings menu in Claude, introduced with the menu that Anthropic announced on Dec 10, 2026 for Team and Enterprise plans. It holds the Billing and Usage pages. The same update renamed one page: what used to be called History carries the name Billing history in the new menu.